A hex color code in Claude's JSON output can be described with anchors, a character class, and a group:

```json
{ "type": "string", "pattern": "^#([0-9a-f][0-9a-f])+$" }
```

Everything in it is supported by the `pattern` keyword of structured outputs. Partial matching works too, without `^` and `$`. Besides `[]`, `(...)`, and `+`, the keyword handles `.`, `\d`, `\w`, `\s`, `*`, `?`, and simple `{n,m}` quantifiers. Keep the expression modest, since a complex one might bring a 400 error. Certain rules vary on Claude 5.5 and earlier models.